**Troubleshooting: input tokens keep climbing although `compaction_control` is enabled**

*Symptom.* A Python agent using the Anthropic SDK tool runner (`client.beta.messages.tool_runner`) passes `compaction_control={"enabled": True}`, yet `message.usage.input_tokens` rises on every turn and the history never shrinks.

*Why the tokens rise.* Each tool use sends Claude the whole conversation so far, with all previous tool results, so growth is linear until something clears the history. In a ticket queue, one ticket's classification and drafted response remain in context while the agent handles the next, which is called context pollution. The bill compounds too: by the fifth ticket, data from all four earlier tickets travels with every API call.

*Likely cause.* Compaction, the step that swaps the history for a summary, starts only when the token count passes `context_token_threshold`. That optional field defaults to 100,000. A workflow can be expensive in total while each request stays far below the default. In the Claude Cookbook tutorial of November 24, 2025, an uncompacted five-ticket run used 204,416 input tokens overall, but its largest single turn had 9,475.

*Fix.* Set a threshold that fits the size of the work:

```python
compaction_control={
    "enabled": True,
    "context_token_threshold": 5000,
}
```

*What success looks like.* With this 5,000-token setting, the tutorial's run compacted after turn 16, which had 4,934 input tokens. The conversation fell from 31 messages to a single message holding the `<summary>`, and turn 17 needed 1,774 input tokens.

*Note for Opus 4.6.* Server-side compaction is recommended for that model and handles context management without SDK-level configuration.